**Q: Clicked "Add to memory" an hour ago on Claude's legacy memory and nothing looks updated. Did it fail?**

Not necessarily. In Claude's legacy memory experience, your updated memory appears within 24 hours after the import completes, so an hour is still inside the window. When you click "Add to memory," Claude extracts key information from the pasted export text and stores it as individual memory edits, which you can review by clicking "Manage edits." Imports are experimental, so Claude may not always successfully incorporate them. Legacy users see Memory in Settings > Capabilities or a "Generate memory from chat history" setting; Enterprise plans on legacy memory can't currently import.